# Pull request template: switch to adaptive thinking

Copy this template into any pull request that moves Claude API calls from extended thinking (`thinking.type` `"enabled"` with `budget_tokens`) to adaptive thinking.

## Before editing

The `/claude-api` command can report the impact first. Prompt it to check what moving off extended thinking changes in this project, and add "Don't edit code." to see what would break. It can also be prompted to migrate the project from extended thinking to adaptive thinking.

## Required changes

- [ ] `budget_tokens` is gone and `thinking.type` is `"adaptive"`.
- [ ] `output_config.effort`, which now sets thinking depth, was chosen from our evaluations.
- [ ] `interleaved-thinking-2025-05-14` no longer appears in the betas.
- [ ] Responses are read by block type, with or without thinking.
- [ ] `display` is set if the product shows thinking text.
- [ ] `max_tokens` leaves room for thinking and the answer.

## For reviewers

Search for code that expects a thinking block in every response. Adaptive thinking can produce a response with none, so Python SDK parsing should test each block's type:

```python
for block in response.content:
    if block.type == "text":
        print(block.text)
```

This loop prints the answer whether or not a thinking block comes before it.

## Deployment note

Expect a prompt cache miss on the first request after the change. Thinking settings are part of the cached prompt, so going from `"enabled"` with a budget to `"adaptive"` alters what was cached.